**Decision Guide: Checks Before Conveying a GPL v3.0 Work**

These questions come from sections 11, 12 and 13 of the GNU General Public License v3.0, whose text Anthropic's anthropics/skills repository reproduces for FFmpeg 7.0.2. A "covered work" is a work that the License governs.

**1. Does another obligation contradict the License?**
Conditions imposed by court order, agreement or otherwise do not excuse you, according to section 12, "No Surrender of Others' Freedom". If the License and your other obligations cannot both be satisfied, you may not convey the work at all. The License gives an example: after agreeing to collect a royalty for further conveying from your recipients, the only way to satisfy both sets of terms is to refrain entirely from conveying the Program.

**2. Are you knowingly relying on a patent license?**
If so, check whether the Corresponding Source, the work's source code, is available for anyone to copy, free of charge and under the License, through a publicly available network server or other readily accessible means. When it is not, section 11 requires one of three actions:
- cause the Corresponding Source to be available in that way;
- deprive yourself of the patent license's benefit for this particular work;
- extend the patent license to downstream recipients, consistently with the License.

**3. Is the work combined with Affero-licensed code?**
Section 13 permits you to link or combine a covered work with a work under version 3 of the GNU Affero General Public License into a single combined work, and to convey the result. The GPL's terms keep applying to the part that is the covered work. The special requirements in section 13 of the Affero license, which concern interaction through a network, apply to the combination as such.